**Selecting Claude Opus 5.5 as the LlamaIndex LLM**

To have Claude Opus 5.5 do the reasoning for a LlamaIndex agent in Python, a program needs an LLM object that points at that model. The Claude Cookbook's March 2024 notebook on ReAct agents, which installs the `llama-index-llms-anthropic` package, identifies the model with the string `claude-opus-5-5`. It hands that string to the `Anthropic` class from the `llama_index.llms.anthropic` module.

```python
from llama_index.llms.anthropic import Anthropic

llm = Anthropic(model="claude-opus-5-5")
```